A deal has stalled for weeks, and the account executive who owns it suspects that one of her company's partners could get the conversation going again. She does not know which partner, what to ask for, or how to word the request.

Those three gaps match the three steps of `crossbeam-co-sell-copilot`, a skill in the Crossbeam Skills plugin in the Claude marketplace. The listing describes it as helping a rep "win, unblock, or break into an account by bringing in the right partner." It first finds who can help. It then works out the specific co-sell play, meaning the plan for selling together with that partner. Finally it drafts the outreach that gets the play moving. Her stalled deal is the "unblock" case, and the same skill is meant for accounts she is trying to win or enter.